# Preflight checklist: four checks before pressing Enter on `orchestration_mode.py`

Use this list before launching Anthropic's Python orchestration mode example for the Claude API. The script runs `claude-opus-5-6` in a mode where substantive requests are split among parallel subagents, a step called fan-out. It relies on mid-conversation system messages, whose availability depends on the model and platform.

**1. Which directory is the shell in?** The agents work wherever the command is started. To have a repository reviewed, change to its root first:

```bash
python orchestration_mode.py "Review this repository for flaky tests and propose fixes."
```

**2. Is a task on the command line?** Omitting the argument does not stop the script. It falls back to a built-in prompt and begins with the mode on:

```python
task = (
    sys.argv[1]
    if len(sys.argv) > 1
    else "Explore the current directory, then give a thorough review: what it does, "
    "code-quality issues, and concrete improvements."
)
agent = ModeAgent(MODEL)
print(agent.turn(task))
```

`ModeAgent` is the example's agent loop and `MODEL` holds the model ID. A bare launch therefore sends the agents exploring the current directory.

**3. Is it acceptable for model-written commands to run here?** Nothing isolates the bash tool. Each command the model writes is executed directly on your machine, so both the directory and the surrounding environment must be ones you are comfortable exposing.

**4. Does that answer still hold with several agents at once?** During fan-out, multiple agents run side by side, and every one of them can issue unsandboxed bash commands on the same host. Fan-out also multiplies token usage, since one request can spawn many subagent conversations.

If the plan goes further than local experimentation, stop here and add sandboxing before adapting the example.